Neighborhood libraries use a reading-recommendation kiosk written in Python, and its maintainer has been patching the outgoing JSON by hand to record which library each Claude request comes from. The kiosk talks to Claude in Amazon Bedrock (`bedrock-mantle`).

The patch is unnecessary. A Claude Platform user profile attributes a request to an end customer, and Amazon Bedrock expects its ID in a top-level `user_profile_id` body field rather than a header. The latest Python SDK client for `bedrock-mantle` puts it there:

```python
from anthropic import AnthropicBedrockMantle

client = AnthropicBedrockMantle(aws_region="us-east-1")

message = client.messages.create(
    model="anthropic.claude-opus-5-5",
    max_tokens=1024,
    messages=[{"role": "user", "content": "Hello, Claude"}],
    user_profile_id="uprof_011CZkZCu8hGbp5mYRQgUmz9",
)

print(message)
```

This call sends Claude Opus 5.5 a request tagged with that library's profile. The AWS account making it must already be linked to the organization that created the profile.